**Q: Auth options for Claude Code on Microsoft Foundry?**

There are three, and you choose whichever best fits your security requirements:

- **API key:** copy a key from the Microsoft Foundry portal and set it as `ANTHROPIC_FOUNDRY_API_KEY`.
- **Microsoft Entra ID:** Claude Code obtains tokens through the Azure SDK default credential chain, for instance from an `az login` session, which leaves you with no API key to store.
- **Bearer token:** some other process obtains a Microsoft Entra ID access token, and you pass it to Claude Code in `ANTHROPIC_FOUNDRY_AUTH_TOKEN`.

If `ANTHROPIC_FOUNDRY_AUTH_TOKEN` is set, it takes precedence over the API key and the default credential chain.